"Which permission actually shows the conversation text?" asks the lead of a studio that makes a tabletop role-playing companion on Claude Platform on AWS. Four people will handle messages flagged by automated safety monitoring, and she wants just one of them reading what players typed and what came back.

The Safety Cases API, which teams use to review flagged messages, puts that ability behind a single IAM action. `RevealAccountComplianceReviewItem` authorizes `GET /v1/compliance/review/items/{id}`, and no other Safety Cases action authorizes reading the prompts and responses of flagged messages. She adds `aws-external-anthropic:RevealAccountComplianceReviewItem` to one role and leaves it off the other three.

The grant is broad. The action is account-scoped, takes `Resource: "*"`, and cannot be restricted to one workspace or region. Whoever receives it should be trusted with every Safety Case and flagged message in the organization.